**Auto mode and `authorization_token` in Managed Agents (Anthropic TypeScript SDK 0.125.0)**

Auto mode tool permissions for Managed Agents were added to the Anthropic TypeScript SDK in version 0.125.0, released on 2026-09-10. The `authorization_token` requirement was relaxed in that version too: Managed Agents sessions gained support for mounting a GitHub repository without the token. This support applied to public repositories.